A city library system is getting a small web form where a branch manager picks a Claude plugin, picks a staff team from a dropdown, and clicks save. The developer filled the plugin list easily but cannot find a call that returns the teams.

The Plugins API for Claude Enterprise has no such call. Its 18 endpoints cover plugins, plugin versions, installation settings, shares, and plugin marketplaces. An installation setting decides who can use an organization-owned plugin, for the whole organization or for one group, and the group IDs that it uses begin with `rbac_group_`. Those IDs are supplied by the user management group endpoints. The form should fill its dropdown from those endpoints, keep each group's `rbac_group_` ID behind the option, and use that ID when it sets the group's setting through `POST /v1/organizations/plugins/{plugin_id}/installation_settings/{target}`.